The head of a support-engineering rota doesn't want software deciding alone when her people get paged or which team gets called. She asks where in the setup those choices are made.

In Anthropic's On-Call Kit they belong to Phase 2, Interview, where humans settle them. The kit's fictional web-shop example spent about 20 minutes on four decisions:

- Paging thresholds were set. The suggestion mined from past incidents was accepted for decline rate, and the latency one was tightened.
- Both routing conflicts were resolved in favor of who actually responds.
- Deploy windows were bound to the release channel.
- The read-only guarantee was confirmed.

The phase's output is a completed `ONCALL.md`. The copy included in `examples/run1-webshop` is the version as later amended, so it also holds additions from the example's second month.